Darnell supports two engineering groups using Claude Code. One connects through a cloud provider, the other through a Claude apps gateway, and both report that `Shift+Up` never changes how hard Claude works.

Those keys belong to Claude Code's effort shortcuts: `Shift+Up` or `Ctrl+X =` raises the effort level one step, and `Shift+Down` or `Ctrl+X -` lowers it. Availability depends on the connection.

For the cloud provider group, Darnell checks three things:

* Claude Code is v2.1.354 or later.
* The model is Fable 5.1 or later, or version 5.5 or later of Opus, Sonnet, or Haiku.
* `CLAUDE_CODE_DISABLE_EXPERIMENTAL_BETAS` isn't set, because setting it makes the shortcuts unavailable.

The gateway group has nothing to fix, since the shortcuts aren't available through a Claude apps gateway. When a shortcut doesn't change the level, the alternative is to pick one with `/effort`.